**What actually breaks if trials in a Claude agent eval reuse the same database and working directory? Each case touches different things, mostly.**

"Mostly" leaves room for three problems. One case's side effects can leak into another case's score, for example when a row written by one trial is still present while the next is graded. An agent can read hints left by an earlier run, such as files or git history, so its score reflects leftovers rather than its own work. Results also become order-dependent, changing with the sequence in which cases execute.

The fix is isolation: start each (case, rep), meaning each repetition of each test case, from a fresh environment with nothing carried over from a previous trial.